**`beta_rejected` on a `not_requested` line**

`beta_rejected` in the Claude Desktop diagnostic report means that your LLM gateway, or the provider behind it, returned a `400`, `403`, `422`, `500`, or `502` to an earlier request that asked for the Auto mode review, so the session stopped asking. The gateway's logs show which of the two refused. If the gateway did, have it accept both `dangerous-tool-use-2026-09-03` and `dangerous-tool-use-2026-10-15`, plus the `safeguards` field. If the provider did, follow the `server_unsupported` steps, such as using a provider and model that run the review.